**Q: Do I hand the admin the CA's private key along with the cert? And where do they click? Setting up our own certificates on an MCP tunnel in Claude Enterprise.**

Send only `ca.crt`, and keep the CA key secret. The certificate authority (CA) must be dedicated to the tunnel and meet the CA certificate requirements.

The person who adds it has to be an Owner or Primary Owner. In claude.ai, they go to **Organization settings > Tunnels** (https://claude.ai/admin-settings/tunnels), open the tunnel's page, and add the file with **Add certificate**. Afterward, have them copy the full fingerprint from the new row so that you can compare it with the fingerprint of your local `ca.crt`.